**Python setup in the Claude Cookbook multiagent recipe**

The Claude Cookbook recipe "Multiagent: coordinate a specialist team" (May 3, 2026), which uses the Claude Managed Agents beta, begins by installing the `anthropic` Python SDK at version 0.121.0 or later along with `python-dotenv`. It then builds a client with `anthropic.Anthropic()`. Two model settings are read from environment variables, one for the agents and one for the advisor that the coordinator consults, and each falls back to `claude-opus-5`.

```python
%pip install -qU "anthropic>=0.121.0" python-dotenv

import os
import anthropic
from dotenv import load_dotenv

load_dotenv()
MODEL = os.environ.get("COOKBOOK_MODEL", "claude-opus-5")
ADVISOR_MODEL = os.environ.get("COOKBOOK_ADVISOR_MODEL", "claude-opus-5")
client = anthropic.Anthropic()
```